The `org:admin` scope is what an OAuth access token must carry to call the Claude API's five service account workspace member endpoints: list, create, get, update and delete. Such a token comes from one of two places. The first is the login command below, and the second is a workload identity federation (WIF) rule. Admin API keys are not accepted on any of the five endpoints.

```
ant auth login --scope org:admin
```